"What else can we speed up?" is a common question from teams whose Claude API application has streaming and prompt caching switched on. Answering it with new ideas straight away risks overlooking a feature that is configured but not taking effect. The first move is to look in the code or logs for evidence that each existing feature works. For prompt caching, one such piece of evidence is a cache read count above zero.